Building evals from real traffic is one use of Claude OpenTelemetry traces, so a destination that both observes and evaluates can suit that work. If the agents also need securing, Splunk covers observing, evaluating, and securing them. If open source matters, Langfuse offers agent observability and evaluation on that basis. For a single unified platform aimed at AI observability and evaluation, the match is Arize AI. Anthropic names each of these as a partner for traces from the Claude API and the Anthropic SDK.